An infrastructure engineer at a telecom keeps configuration in Git and wants a merged pull request to edit the permission sets that staff hold in Claude Enterprise. Those sets are custom roles, and the Admin API only reads them. Changes are made in claude.ai organization settings.

The pipeline can still take a snapshot of the roles. `GET /v1/organizations/rbac_roles` lists them with an Enterprise Admin API key that has the `read:members` scope. In the Python SDK:

```python
client = anthropic.Anthropic()

roles = client.beta.organization.rbac_roles.list(limit=20)

for role in roles:
    print(f"{role.id}: {role.display_name}")
```

`GET /v1/organizations/rbac_roles/{rbac_role_id}/permissions` returns what each role grants. The snapshot should be keyed on `id`, because Anthropic might change the `display_name` of a role that it provisioned. When the repository and the snapshot differ, a person makes the edit in claude.ai.